**`org_purview_sensitivity_label_updated` and its `action` field**

`org_purview_sensitivity_label_updated` is a Claude Compliance API activity type, listed by `GET /v1/compliance/activities`. It records that a Microsoft Purview sensitivity label was added to, or removed from, the organization's list of blocked labels. The `action` field gives the direction:

- `"blocked"`: the label was added to the list.
- `"unblocked"`: the label was removed, either on its own or as part of unlinking the tenant.
- `"unspecified"`: the third possible value.